A tutoring marketplace's automation registers a Slack channel for each subject team, then posts "Claude is ready here." Tutors reply that Claude is nowhere in the channel.

The automation uses the Claude Tag API, the Claude Enterprise beta that manages Claude Tag, Claude as a teammate in Slack. Setting up a channel through this API does two things: it gives the channel an ID in the API and stores its settings. It does not add Claude to the channel in Slack, so the announcement came too early.

The automation should also save the `id` from the setup response, which looks like `slch_011CZkZmRt4vNq8sHbYw2KdX`. Later changes to Claude Tag settings use that value. Slack's own channel ID, such as `C05HJKL6MNP`, is sent during setup but is not the ID for those changes.